`AnthropicBedrockClient` is the Anthropic C# SDK class for the `bedrock-runtime` endpoint of Amazon Bedrock, where it works with the `InvokeModel` API. You get it from the `Anthropic.Bedrock` NuGet package. It accepts credentials in two forms: explicit credentials that your code supplies, or `AnthropicBedrockCredentialsHelper.FromEnv()`. Applications on the `bedrock-mantle` endpoint use `AnthropicBedrockMantleClient` from the same package instead.